**Need a quick list of top-level labels for a Claude-based ticket classifier. Suggestions?**

These twelve example user intent categories, each describing what a customer wants, give you something to work from:

- Technical issue
- Account management
- Product information
- User guidance
- Feedback
- Order-related
- Service request
- Security concerns
- Compliance and legal
- Emergency support
- Training and education
- Integration and API

They are examples rather than a required set, so shape the list to your own support system. Whichever labels you settle on, define them carefully: how effectively Claude routes support tickets is directly proportional to how well-defined your categories are.